The Claude Academy MCP server, which backs the Claude Academy connector, is a standard Streamable HTTP server for the Model Context Protocol (MCP). It therefore works with other MCP clients besides Claude on the web and desktop, Claude Cowork, and Claude Code. Opening its address, https://academy.claude.com/mcp, in a browser returns a JSON configuration snippet that is ready to paste.